**Q: Can someone give me a terminal one-liner to grab the text of an artifact version? I have the version ID and our Compliance API key, and I'd rather not write a script.**

A: Curl handles it. Set `ARTIFACT_VERSION_ID` to the version's tagged ID (something like `claude_artifact_version_abc123`) and `ANTHROPIC_COMPLIANCE_API_KEY` to your key, then call the Download artifact content endpoint of the Claude API's Compliance API:

```bash
curl https://api.anthropic.com/v1/compliance/apps/artifacts/$ARTIFACT_VERSION_ID/content \
    -H 'anthropic-version: 2026-10-21' \
    -H "Authorization: Bearer $ANTHROPIC_COMPLIANCE_API_KEY"
```

This GET request sends the `anthropic-version` header with `2026-10-21` and passes the key as a bearer token. Keep the double quotes on the `Authorization` header so the shell expands the variable. The response holds the full text content of that artifact version.